**I'm defining a struct for the oldest leaf format in Anthropic's Access Transparency log. What goes in it, and what can I mark optional?**

For leaf version `0x01`, mark nothing optional. The transparency log is in beta, and a leaf is its entry for one `anthropic_access` or `cmek_preserve` event. Version `0x01` fixes 11 fields, every one required.

Nine sit at the top level as plain values: `id`, `type`, `created_at`, `accessed_at`, `organization_id`, `organization_uuid`, `workspace_id`, `accessor_department`, and `reason_code`. Two are nested objects: `actor`, holding `type` and `email_address`, and `resource_details`, holding `type`, `id`, and `parent`.

"Required" describes the key, not the value. Your struct must still allow `null`, because a required field that the Activity Feed omits or serves as `null` is written into the leaf as `null`.